Whether Anthropic has verified a developer's identity is shown in the Claude marketplace through the developer tier on a plugin's listing. Plugins whose developers have had their identity verified by Anthropic are marked Verified. One plugin with that tier is the collection of DevExpress Blazor skills for Grid, charts, AI Chat and other components, listed as DevExpress Blazor Components.